The reports produced by a warehouse manager's inventory skill look correct, yet every test run takes longer than she expected. Nothing in the finished files explains the delay.

Her case fits the "keep the prompt lean" principle of the skill-creator skill, part of Anthropic's claude-plugins-official repository. It tells Claude to remove parts of a skill that aren't pulling their weight, and to read the transcripts of the test runs rather than only the final outputs. A transcript can show time spent on unproductive work even when the end result is acceptable.

If the transcripts suggest that the skill itself is making the model waste time this way, Claude can try deleting the parts that cause the behavior and see what happens. Skill-creator frames the removal as something to try, with the outcome observed afterward.